A game developer named Tobias keeps his engine in one folder and the shared asset tools in a sibling folder. He starts Claude Code in the engine folder, and whenever a bug crosses into the tools he copies those files over by hand so that Claude can work with them. The copies keep going stale.

The setting that replaces the copying is `permissions.additionalDirectories`. It gives Claude file access to directories outside the current one, so Tobias names the tools folder there and Claude works with the real files.

Claude Code accepts this key in any of its settings files. Those are the user file `~/.claude/settings.json`, the project file `.claude/settings.json`, the local file `.claude/settings.local.json`, and managed settings deployed by an organization. Because the two folders belong to one project, Tobias adds the key to a settings file in the engine's `.claude` folder.